**Decision guide: where human effort goes when coding agents do the implementation**

This guide applies the foreword of Anthropic's 2026 Agentic Coding Trends Report to decisions a software team faces when working with coding agents, the AI systems that carry out development tasks.

**Deciding whether AI can be left to run alone.** The report argues that the AI transformation of software development is fundamentally collaborative. It describes AI as a constant collaborator whose effective use still requires work from people. A team following this view plans for thoughtful set-up and prompting, active supervision, validation, and human judgment.

**Deciding where to look hardest.** Anthropic says those requirements hold especially for high-stakes work. A team weighing two tasks would therefore give particular attention to supervising and validating the one with more at stake.

**Deciding how to organize oversight as speed rises.** The report's claim is that organizations which figure out how to scale human oversight without creating bottlenecks are better positioned to maintain quality while moving faster. Both halves of the condition matter: the oversight has to scale, and it has to avoid becoming a bottleneck.

**Deciding what engineers should spend time on.** Anthropic predicted that engineers who wrote every line of code only a few years earlier would increasingly orchestrate long-running systems of agents. With those agents handling implementation details, the engineers' focus can move to architecture and strategy. This was a forecast for 2026.

**Deciding whether timing matters.** According to the report, the gap between early adopters and late movers in agentic coding is widening.